`max_tokens: 0` turns a Claude API request into a cache pre-warm. The API runs prefill, its pass over the input prompt, and writes the prompt cache at the `cache_control` breakpoint without generating a reply. Sent at startup or on an interval, such a request eliminates the cache-miss latency that the first real request would otherwise face. It is rejected as an `invalid_request_error` inside a Message Batches request or with `stream: true`, `thinking.type: "enabled"`, `output_config.format`, or a `tool_choice` of `{"type":"tool"}` or `{"type":"any"}`.